Requests rejected while your encryption key was switched off don't run automatically once you switch it back on, because Claude doesn't retry them. On the Messages API you can recognize these failures by their status and code: in a workspace whose customer-managed encryption key (CMEK) is disabled, requests return a 400 error with the code `cmek_key_disabled`.